A plugin developer who wants organization members to connect at Claude login, with no sign-in page and no re-authorizing, needs the plugin's MCP server to accept Claude as a trusted issuer. Anthropic's changelog entry of November 3, 2026 says that people building plugins can add this support. The feature involved is Claude's plugin auto-connect beta, which admins select as the Claude-issued option under Managed authorization.